Reviewing a pull request for a dialysis center's shift summary tool, an engineer sees output fields named after the day's patients:

```json
{ "properties": { "r_alvarez_fluid_removed": { "type": "string" } } }
```

This has to change. With Claude API structured outputs or tools that set `strict: true`, schemas are cached apart from message content and lack the same protections for protected health information (PHI). The ban on PHI in schemas applies in four places the reviewer should check: property names, `enum` values, `const` values, and `pattern` regular expressions. A patient list in an `enum` or a record number in a `pattern` breaks the rule just as this field name does.

The fix uses neutral names:

```json
{ "properties": { "patient": { "type": "string" }, "fluid_removed": { "type": "string" } } }
```

Patient details then appear only in message content, where HIPAA safeguards protect them.